Lucia is designing a dashboard of what Claude says to developers in Claude Code. Her first draft assumes that every logged reply is the same kind of record, and she wants to check that before shipping.

Claude Code's OpenTelemetry event `claude_code.assistant_response` covers two kinds. One holds the text of an API response. The other holds a message that Claude wrote to the user by calling a tool. The `tool_use_id` attribute separates them: only the tool-sent message has it.

An event without `tool_use_id` is a text reply. Claude Code logs it after an API request that returns text content from the model, and it includes only the response's text blocks. Lucia can split her panels on whether `tool_use_id` is present. The tool-sent kind requires Claude Code v2.1.332 or later and arrives only while response text is included in the export.